A recovery run by Anthropic follows your own repair of a failed customer-owned Amazon S3 bucket in Enterprise Frontier Safeguards (EFS, in beta), and it isn't guaranteed to succeed. Your part is to restore the bucket as soon as you can and to keep Anthropic informed. If Anthropic can't write to the bucket for more than about an hour, tell your Anthropic account team at once. Tell them again when the bucket works.